For a product reveal, a video can move wide → medium → close with a Nano Banana edit only on the macro middle segment; the QuickDesign skill calls that Framing progression. New camera angles in every segment call for Angle-cut, which adds 12-48 credits for each edit. Plain UGC (user-generated-content style) video defaults to the cheapest choice, reusing one image throughout, named Single reference and marked as recommended. The skill, in anthropics/claude-plugins-community, has Claude offer these three styles when the user has not specified a transition style.